Oluwaseun maintains a small admin tool for a nonprofit. After the tool adds a volunteer developer to a Workspace, he wants it to write a log line saying who joined, where, and with what access. At the moment he logs the values he sent, and he would rather log what came back.

The Claude API's Create Workspace Member endpoint (beta, `POST /v1/organizations/workspaces/{workspace_id}/members`) returns a `BetaWorkspaceMember` object that contains everything he needs. It has four fields:

- `type`, the object type, which for Workspace Members is always `"workspace_member"`
- `user_id`, a string
- `workspace_id`, a string
- `workspace_role`, the member's role

His log line can read `user_id`, `workspace_id` and `workspace_role` straight from the response. Because `type` never varies for this object, he can also compare it with `"workspace_member"` as a quick check that he parsed the expected kind of object.